A gym's class-booking chatbot needs to send Claude a member's message, read the reply and notice when Claude asks to check the timetable. Its C# developer keeps scrolling through autocomplete, guessing where each class might be, and wants nothing that is in beta.

In the official Anthropic C# SDK, one import supplies the non-beta request and response types for the Messages API:

```csharp
using Anthropic.Models.Messages;
```

This namespace holds `MessageCreateParams`, `Model` and `Speed` for the request, along with `UserMessageParam` and `AssistantMessageParam` for the two sides of the conversation. For content it has `ContentBlock`, `TextBlock` and `ToolUseBlock`. For the timetable lookup it has the `Tool*` tool definition classes and `ToolResultBlockParam`. These types go with `client.Messages.*` calls. Calls through `client.Beta.Messages.*` use a different namespace, `Anthropic.Models.Beta.Messages`.